**How do I get Claude in Outlook to (re)learn my writing style?**

There are two ways in. Claude for Outlook asks during setup, if Claude can already reach your mailbox. After that, open Settings and look under Writing style for the "Learn my writing style" button. It is present wherever the add-in has a per-user key, an identifier it uses to mark the guide as yours. Pressing the button first tells you what Claude will read, and the read of sent mail runs only after you confirm. To learn the style again later, use the same button and confirm again, because an earlier agreement isn't kept.